The design-critique skill in Anthropic's Design plugin (GitHub repository anthropics/knowledge-work-plugins) offers users three tips. First, share the context: a line such as "This is a checkout flow for a B2B SaaS" helps make the feedback relevant. Second, specify the stage, because early exploration gets different feedback than final polish. Third, ask for a focus: "Just look at the navigation" brings more depth on one area.